**MCP server declared, vault attached, calls still fail auth. What do I check?**

Compare two URLs. In Claude Managed Agents (beta), a vault credential carries an `mcp_server_url`, and the agent definition declares each server's address in `mcp_servers[].url`. These must refer to the same server for the credential to match. For an agent that declares this server:

```json
{ "type": "url", "name": "github", "url": "https://api.githubcopilot.com/mcp/" }
```

the credential's `mcp_server_url` needs to point at that same GitHub MCP endpoint. The two values are normalized before comparison, so host casing, a default port or a trailing slash isn't the culprit. Look for a different path, a different subdomain or a non-default port. In a multiagent session, compare against the URL on the agent whose calls are failing.